Blue-green, canary and rolling updates; service startup ordering and dependency injection; service health checks and metric validation; automatic rollback when a failure is detected; multi-stage approval processes. These items are grouped, in that order, under five labels: deployment strategies, dependency management, health monitoring, rollback automation and approval workflows. Together they form the stated expertise of the example deployment-orchestrator agent in `enterprise-devops`, the advanced sample plugin that Anthropic's plugin-dev plugin includes in its plugin-structure skill.